Weeks before launch, Luis is calling his veterinary scheduling add-on for Claude `My_Helper`. He figures any label will do for now and that marketing can rename it after the first customers have it.

That plan doesn't work for a Claude plugin. People install and refer to a plugin by the `name` field in its manifest, `.claude-plugin/plugin.json`, and the name should never change after release. Luis needs to settle it before he ships.

The name should be lowercase words joined by hyphens, in the style of `expense-reports`, and specific to the product. `My_Helper` fails on both counts: it uses capitals and an underscore, and it says nothing about what the product is. Luis picks a name that does:

```json
{
  "name": "vet-appointments",
  "displayName": "Vet Appointments"
}
```

The snippet shows only two of the manifest's fields.